Sam is filling in a spreadsheet with one row for each kind of message that his team's Claude Code gateway sends out. He reaches the row for swapping a session's token and has typed "token only" in the contents column.

That entry is too short. The gateway is the self-hosted Agent Proxy, and the swap is token redemption, in which the proxy redeems a session's token for an Anthropic token, one that the Anthropic API accepts directly. A redemption call from the proxy to Anthropic can carry the request's unredacted path, without its query string.

Registration adds one more item. A runner is the pod, VM, or container that takes a session, and when it registers, the redemption carries the secret that the runner starts with. Sam updates the row to list the path, minus the query string, and the starting secret at registration.